**Prompt v1 in the Claude Academy prompt evaluation example**

Prompt v1 is the starting prompt in the prompt evaluation example of Claude Academy's "Building with the Claude API" course. It is a short Python f-string template that asks for a solution and inserts a task description through the `{task}` placeholder:

```python
prompt = f"""
Please provide a solution to the following task:
{task}
"""
```

The goal set for this prompt is helping users write Python code, JSON configuration files or regular expressions for AWS use cases.